An indie film distributor enters its shorts into festivals through web forms, and each form asks for a poster. Claude can fill in the text fields, but attaching the image isn't available.

In the browser toolset (beta, Claude Platform Python and TypeScript SDKs), the `file_upload` member is off by default. Four things turn it on: a driver class that implements `file_upload`, a config that enables it, a `confirm` callable, which this member requires, and a file policy.

```python
from anthropic.tools.browser import BetaLocalFilePolicy

browser = MyBrowser(  # your driver, implementing file_upload
    backend,
    configs={"file_upload": {"enabled": True}},
    confirm=confirm,  # your callable: True runs a call, False refuses it
    url_policy=url_policy,  # your check on navigate URLs
    file_policy=BetaLocalFilePolicy(
        upload_roots=["/task/uploads"],
        download_dir="/task/downloads",
        expose_download_paths=False,
    ),
)
```

TypeScript uses `configs: { file_upload: { enabled: true } }` and `filePolicy`. Give the policy one upload directory holding only this task's posters. The shipped policy protects only a browser on the SDK process's filesystem.